**Q: So prompt caching saves Claude's answer and replays it when I ask the same thing again?**

That's a different idea from what the Claude API's prompt caching does. What gets saved is the preprocessing performed on the input message, which consists of three steps: tokenizing the prompt into smaller pieces, creating embeddings for each token, and adding context from the surrounding text. Generating the output text is a separate, fourth step, and it is not what the cache holds. Take a message asking Claude to summarize a long text: the cache pairs that message with the three preprocessing steps done on it, not with the summary. The savings come from Claude not having to reprocess input it has already handled.